**1M-token context window, no header**

The 1M-token context window of Claude Opus 5.6 is available without any beta header. For code migrating from Claude Opus 4.5 or Claude Opus 4.1, that is a rise from 200k tokens. An ordinary Messages API request with the new model ID gets the larger window:

```json
{
  "model": "claude-opus-5-6",
  "max_tokens": 4096,
  "messages": [{ "role": "user", "content": "..." }]
}
```